**I skipped `effort` when moving my managed agent to a new model. It falls back to the Messages API default, I assume?**

That assumption isn't safe. `effort` sets the model's effort level and lives inside the agent's `model` field in Claude Managed Agents (beta). When an update to a new model omits it, a default level for that model applies, provided the model takes an effort level at all. That default might not match the one the same model has on the Messages API. Your earlier level isn't carried over either, since the update replaces the whole `model` value. Pick the level afresh, using the new model's recommended level as your starting point, and include it in the update.